**Questions and answers on workflow security in anthropics/claude-code**

*Where are the rules written, and for whom?*
They are in the CLAUDE.md file of the anthropics/claude-code GitHub repository, which addresses Claude Code and other coding agents working in that repository.

*What has to survive any workflow change?*
Jobs that call Claude have three protections: an egress-firewall runner, which filters a job's outbound network traffic; a network allow list, which names the hosts those jobs may reach; and auto permission mode, set with `--permission-mode auto`. CLAUDE.md says to keep them when adding or editing a workflow.

*The Claude Code action sets `acceptEdits` for mentions. Does that defeat auto mode?*
It does not. The `claude.yml` workflow answers `@claude` mentions, and for those the action sets `--permission-mode acceptEdits`. The workflow's own `claude_args` contains `--permission-mode auto`, which comes later and replaces the earlier flag.

*What if a job cannot use the firewall runner or auto mode?*
It is added to the matching exemption table in `.github/scripts/check_workflow_hardening.py`, with the reason stated. The repository's hardening check, `.github/workflows/workflow-hardening.yml`, must not be skipped or weakened.

*May a job exempt from auto mode choose a different permission mode?*
No. A job listed in `EXEMPT_FROM_AUTO_MODE` must set no permission mode at all.

*What else does CLAUDE.md ask of GitHub Actions workflows?*
It gives two more instructions. Each workflow's `permissions:` block is to be kept minimal, and tokens and environment variables are never to be printed in workflow logs.